**SCCs: what are they, and what do they have to do with my Claude Max account?**

SCC stands for Standard Contractual Clauses. Anthropic includes them in legal agreements with its partners to ensure that the appropriate data protection standards are in place. They matter to your account because Anthropic may process data in different countries where it or its partners operate, and SCCs are one of the two protections it uses when data is transferred outside the European Economic Area (EEA) or the UK. The other is adequacy decisions, for countries the European Commission recognizes as having adequate standards. This applies to consumer products such as Claude Free, Pro and Max, and to Claude Code used from those accounts.